The head of sales development at a growing software firm has more prospects writing in than her representatives can answer. She wonders whether any company has handed that first contact to an AI agent and what changed afterward.

Anthropic did this with its own sales team, which rebuilt its inbound process with Claude Managed Agents. Inbound here means the customers who reach out to a company first. According to Carl Johnson, a sales development leader at Anthropic, a Claude-powered buying agent now answers most inbound customers.

Johnson's account, titled "How Anthropic's sales team rebuilt inbound with Claude Managed Agents," also covers how that agent changed the way Anthropic's sales team works. She should read the claim that the agent answers most inbound customers as his report on Anthropic's own team.